A model switch in the middle of a Claude API conversation does not count as a prefix edit under preserved thinking. The prefix check, used on models such as Claude Fable 5.1 and Claude Fable 5.2, compares the `system` prompt, the set of `tools` and the messages before a `thinking` block with those that produced it. Whether the current model can read the block at all is decided by a separate model check. As far as prefix edits go, the switch belongs to tier 0, the class that needs no fix.